**Stock checks stuck behind a busy session**

A restaurant chain's menu planner asks each kitchen's stock system for counts through a custom tool. The developer queues incoming calls and processes them when the session goes idle, and some kitchens' plans stall.

The planning happens in a workflow run, where Claude Managed Agents (beta) runs many agent threads in the background. The session can stay `running` while the run's other threads work, so waiting for `session.status_idle` delays answers. A thread's tool call or confirmation arrives on the primary stream, with `session_thread_id` naming the thread. Answer on arrival, passing the event's `id` as `custom_tool_use_id` for a result or `tool_use_id` for a confirmation. In Python, with `call_tool` as the app's own function:

```python
if event.type == "agent.custom_tool_use" and event.evaluated_permission == "allow":
    result = call_tool(event.name, event.input)
    client.beta.sessions.events.send(
        session_id,
        events=[{
            "type": "user.custom_tool_result",
            "custom_tool_use_id": event.id,
            "content": [{"type": "text", "text": result}],
        }],
    )
```